Audio setup comes before the bot itself in the container start command shown by the Zoom plugin's Linux transcription bot guide, in anthropics/knowledge-work-plugins. The CMD runs the PulseAudio script first and the bot binary second.

```dockerfile
CMD ["/app/setup-pulseaudio.sh && /app/transcription_bot"]
```

Earlier Dockerfile instructions put those paths in place: `COPY` moves `setup-pulseaudio.sh` and `transcription_bot` into `/app/`, `chmod +x` marks the script executable, and the Zoom Meeting SDK directory `zoom_meeting_sdk/` is copied to `/app/lib/`.